A man launching a scheduling app for dog walkers sees visitors hesitate at the sign-up button. A friend tells him to claim that places are running out, although he has no limit on sign-ups.

The `content-creation` skill in Anthropic's marketing plugin, part of the knowledge-work-plugins GitHub repository, covers both urgency and hesitation in its principles for calls to action, the prompts that ask a reader to act. It says to "Create urgency when genuine", with the examples "Join 500 teams already using this" and "Limited spots available". Because his app has no cap, a scarcity line would fail that condition.

The skill offers a second approach, which is to reduce risk. Its sample phrases are "No credit card required", "Cancel anytime" and "Free for 14 days". He could skip the scarcity claim and add whichever of those risk-reducing phrases matches his actual terms.